Without an SDK, a cron-scheduled Claude Managed Agents (beta) deployment is set up with a plain HTTP request. The headers are `x-api-key`, `anthropic-version: 2026-10-21`, `anthropic-beta: managed-agents-2026-04-01` and `content-type: application/json`. The body below, with real agent and environment IDs substituted, goes to `https://api.anthropic.com/v1/deployments`:

```json
{
  "name": "Weekly compliance scan",
  "agent": "$AGENT_ID",
  "environment_id": "$ENVIRONMENT_ID",
  "async_tools": {"type": "enabled"},
  "initial_events": [
    {"type": "user.message", "content": [{"type": "text", "text": "Run the weekly compliance scan."}]}
  ],
  "schedule": {"type": "cron", "expression": "0 20 * * 5", "timezone": "America/New_York"}
}
```